**Q: Where did "New Conversation" go in the Claude Code VS Code extension?**

It was renamed. As of Claude Code 2.1.334, the command is called "New Session". The rename was part of a broader wording change in that release: the Claude Code panel in VS Code switched to the word "session" in place of "conversation" or "chat" across its menus, dialogs and notices. If you have notes or team instructions written for an earlier version that tell people to run "New Conversation", the command they should look for in 2.1.334 is "New Session".